**What should I clear from a Claude Code sandbox before using a customer's token?**

*We configured a `user_oauth` profile so Claude Code bills a Linked billing customer. Is there leftover auth I need to hunt down?*

Remove every other credential, because any of them can take precedence over the profile. For Claude Code that includes the `apiKeyHelper` setting and the `CLAUDE_CODE_OAUTH_TOKEN` environment variable. The general variables `ANTHROPIC_API_KEY` and `ANTHROPIC_AUTH_TOKEN` must go too:

```bash
unset ANTHROPIC_API_KEY ANTHROPIC_AUTH_TOKEN CLAUDE_CODE_OAUTH_TOKEN
```

Those four are examples, so check the sandbox for others. The API key has a cost attached: some clients send it instead of the customer's access token, and Anthropic can then bill you. Linked billing is part of Claude Platform OAuth, currently in beta.